"Write like you're explaining it to a smart colleague over coffee, not like you're writing a memo to file." This direction governs the voice Claude should use when turning a contract review into something a business owner will read. It rests on a view of what business people retain from dealing with legal: whether legal blocked them and whether legal made sense. Both the view and the direction appear in the tone guidance of `stakeholder-summary`, a commercial-legal plugin skill published in Anthropic's claude-for-legal repository.